**Q: The other provider's EFS buckets are already gone from our customer's Google Cloud project. It's empty now, so we can put the customer's new buckets there, right?**

Empty today doesn't settle it. For Enterprise Frontier Safeguards (EFS, in beta) on Claude Models on Google Cloud (Google managed), a project can hold EFS buckets for only one organization, and buckets that you set on the customer's user profile count as your platform's. The check looks back 33 days. If another organization has had EFS buckets in that project during the last 33 days, have the end customer use a separate project.

Ask about more than rival vendors. The other organization might be another platform's, and it might also be the end customer's own.